capital-call-follow-up is a skill in the Juniper Square plugin for Claude, and its job is to follow up on a Juniper Square capital call. It finds every investor who still owes money on the call, and partial payers are counted among them. The skill also checks that the notice was published to those investors and whether they opened it.